An operations lead at a private equity firm is packaging instructions for portfolio-company summaries and cannot decide whether to lock the layout down or leave it open. The skill-creator skill's output-patterns.md reference, part of the financial-analysis plugin in Anthropic's anthropics/financial-services repository, answers with the Template Pattern. Under this pattern, the skill itself contains a template showing the format of the output, and the author matches the level of strictness to what the skill needs. No single degree of rigidity is prescribed. Where requirements are strict, as with API responses or data formats, the template is presented as mandatory. Where adaptation is useful, it is offered as a default that can be adjusted. His first step is to decide which of those two cases his summaries fall into, and then to word the template to match.